A property-management startup uploads building inspection reports to Claude, and its operations lead asks which uploads are taking the most room. The Claude Files API, which stores files for use in Messages API requests, allows 1 TB of total storage per organization, so the question has a practical point.

The listing call already carries what the developer needs. In the Anthropic TypeScript SDK (0.119.0 or later, no beta header), every file object yielded by `client.files.list()` exposes `id`, the file ID; `filename`; and `size_bytes`, the size in bytes.

```typescript
let total = 0;
for await (const f of client.files.list()) {
  total += f.size_bytes;
  console.log(f.id, f.filename, f.size_bytes);
}
console.log(`Total: ${total} bytes`);
```

Here `client` is a `new Anthropic()` instance. The `filename` tells the lead what each report is, and the `id` identifies it in later calls.